API version `2026-10-21` is the one sent by the 2.x line of the `anthropic` Python SDK, and a project gets there through an API-version migration that is distinct from the 0.x to 1.x upgrade. A Python project whose Claude API requests should carry API version `2023-06-01` stays on `anthropic` 1.x, the major version that sends that value.